**Q: Tool list for Scholar Sidekick MCP?**

Scholar Sidekick MCP, a plugin in the Claude marketplace, provides six tools:

- `resolveIdentifier` turns a scholarly identifier into structured bibliographic metadata.
- `formatCitation` formats a citation in one of 10,000+ CSL styles.
- `exportCitation` exports references to formats such as BibTeX, RIS and CSV.
- `checkRetraction` surfaces retractions, corrections and expressions of concern.
- `checkOpenAccess` returns open-access status and the best legal landing-page or PDF URL.
- `verifyCitation` cross-checks a cited title against the record resolved at the cited identifier.

The first three tools accept a single identifier or a batch. The last three each check one citation at a time.